Orion by Gravity is a Claude marketplace plugin whose tool list has four entries for workflows: `list_workflows`, `get_workflow`, `get_workflow_results` and `run_workflow`. These workflow tools are shown on the plugin's page at claude.com/marketplace/plugins/orion, alongside the other tools of Orion, which the page describes as an autonomous AI analyst.